**The `archive` methods for sessions, environments and agents**

`client.beta.sessions.archive`, `client.beta.environments.archive` and `client.beta.agents.archive` are the Anthropic Python SDK methods, in the `beta` namespace, that archive three Claude Managed Agents resources. Each takes the resource's ID. An agent is the saved definition, and a session runs that agent in an environment. Archiving keeps the record for audit and retrieval, tears down any live container, and stops the resource counting against your workspace quotas.

```python
# client = Anthropic(); session, env and agent were created earlier
client.beta.sessions.archive(session.id)
client.beta.environments.archive(env.id)
client.beta.agents.archive(agent.id)
```